A 500 Internal Server Error from the Claude API carries the error type `api_error`. It has two causes: a temporary Anthropic service issue, or a bug in API processing. The error is retryable, and the fix is to retry with exponential backoff, waiting longer after each failure. If the 500 persists, check status.anthropic.com.